A company that offers Enterprise Frontier Safeguards to its customers might run two organizations, one carrying customer traffic and one for its own use. Only the organization carrying customer traffic falls under different rules for recording Anthropic personnel's views of data. This is true whether the company is on Claude Platform, Claude Platform on AWS, or Claude Models on Google Cloud (Anthropic managed). The feature whose rules differ in that one organization is Access Transparency.